A 30% drop in incorrect answers relative to Claude 2.0, together with a 3-4x lower rate of wrongly saying that a document backs a claim it does not support, were results Anthropic credited to training on complex retrieval tasks drawn from the real world. The model that produced these numbers was Claude 2.1, as Anthropic reported in its December 2023 article "Long context prompting for Claude 2.1".